**To timestamp my manuscript with spArxx.io, I assume I have to upload the file so they can stamp a watermark on it. Correct?**

No. According to spArxx.io, the blockchain timestamping connector listed in the Claude marketplace, your file is never uploaded, watermarked or altered. The company calls its process "zero-knowledge by design," meaning that only the file's cryptographic fingerprint ever reaches spArxx.io. It also says the contents of your files remain private to you. For a manuscript, that means spArxx.io receives the fingerprint and returns a timestamp, which it describes as an independently verifiable record that you registered the work first, while the text stays unchanged and in your hands.